**From a `file:///` URI on an MCP server to a summary by Claude (Python)**

A text file exposed by a Model Context Protocol (MCP) server is identified by a URI. Getting it summarized takes a read through your own MCP session (`mcp_client`), a conversion into a content block, and one request from an `AsyncAnthropic()` client.

```python
from anthropic.lib.tools.mcp import mcp_resource_to_content

resource = await mcp_client.read_resource(uri="file:///path/to/doc.txt")
message = {
    "role": "user",
    "content": [
        mcp_resource_to_content(resource),
        {"type": "text", "text": "Summarize this document"},
    ],
}
response = await client.beta.messages.create(
    model="claude-opus-5-6",
    max_tokens=1024,
    messages=[message],
)
```

The Anthropic Python SDK helper responsible for the middle step is `mcp_resource_to_content`.